`display: "omitted"` is the default display for adaptive thinking on Claude Sonnet 5.5, and under it a response may open with a `thinking` block whose `thinking` field is empty. The `between_tools` thinking type, which skips up-front thinking, can also put a `thinking` block first, in that case a progress update. Client code for the Claude API should therefore check the type of each content block and never treat position zero as guaranteed text.